Anthropic's DeepResearch Bench II measurement of November 3, 2026, covered eight combinations of model and effort level on a 50-task research subset. Claude Sonnet 5.5 ran at `high`, Claude Opus 5.5 at `medium`, and both Claude Fable 5.1 and Claude Fable 5.2 at `low`, `medium`, and `high`. All of them used the Messages API with adaptive thinking. Production safety classifiers were on for the three released models. Claude Fable 5.2 was tested before its release and attempted 46 of the 50 tasks, leaving out the four biology tasks.